**Q: What kinds of documents do people actually make with the Jotform Sign plugin for Claude? I'm trying to see whether HR, sales, and our property side could all use it.**

All three appear among the use cases on the Jotform Sign listing in the Claude marketplace. For HR, it names employment contracts and onboarding documents. On the sales and commercial side, it names client agreements and service contracts, sales proposals and approval workflows, and vendor and partnership agreements. Rental and lease agreements cover property. The listing also includes NDAs (non-disclosure agreements) and confidentiality agreements, consent and waiver forms, and internal approvals, policies, and acknowledgments. It introduces these with "Create e-sign documents for all use cases, including:", so they are examples and not a closed list.